**WebFetch domain safety check in Claude Code**

WebFetch is the tool that Claude calls in Claude Code to fetch a web page from a URL. It doesn't request the page immediately. First it sends the URL's hostname to `api.anthropic.com`, where the hostname is checked against Anthropic's domain safety blocklist. For a URL on `example.com`, the check on that hostname runs before any request goes to the site. This step is called the WebFetch domain safety check.